A high eval score doesn't prove that a Claude Code plugin helped, since Claude might do equally well without it. A case at 1.0 with the plugin and 1.0 without it passed for reasons other than the plugin. To isolate the contribution, `claude plugin eval` compares a with-arm score (`WITH`) against a without-arm score (`W/OUT`) and reports the gap as `Δ`, although certain cases run only the with-arm. The repeated runs without the plugin are known as the no-plugin baseline.